Before adding anything to Claude, a retired schoolteacher on a fixed income likes to check two things: whether many people use it, and whether there is much to try at no cost. He was weighing a meditation service and read the Insight Timer listing in the Claude marketplace. According to that listing, Insight Timer is used by 32 million people worldwide. The listing also describes Insight Timer as "home to the world's largest free library of meditation, sleep tracks, breathwork, music, and spiritual talks." Both the user count and the claim about the library's size are the listing's own statements. For him they answered both questions, with a large audience and a free collection across five kinds of content. The page offers an "Add to Claude" button for anyone who decides to go ahead.